The two-statement workspace isolation policy on Claude Platform on AWS restricts an IAM role to one customer's workspace. Statement one allows the service wildcard on that workspace's ARN. Statement two allows `CallWithBearerToken` on `"*"`, which enables API key authentication and can be omitted when the role uses SigV4 only.

```json
{
  "Version": "2012-10-17",
  "Statement": [
    {
      "Effect": "Allow",
      "Action": "aws-external-anthropic:*",
      "Resource": "arn:aws:aws-external-anthropic:us-west-2:123456789012:workspace/wrkspc_01AbCdEf23GhIj"
    },
    {
      "Effect": "Allow",
      "Action": "aws-external-anthropic:CallWithBearerToken",
      "Resource": "*"
    }
  ]
}
```